The nightly health check that Oyvind wrote for a ferry operator's systems always reports green for the company's key setup on the Claude API, even on the night he knew the key was broken. His check looks only at the HTTP status code, and that is the bug. The beta Validate External Key operation, `POST /v1/organizations/external_keys/{external_key_id}/validate`, tests an external key config against the customer's KMS (key management service), and it returns HTTP 200 for both outcomes. The 200 means that the operation completed. Whether the key works is reported by the `status` field in the response. Oyvind's fix is to read that field from the parsed response:

```python
key_works = response["status"] == "success"
```

A `status` of `"failure"` arrives with HTTP 200 as well, and his check should treat it as red.